Before speeding up a Claude application, a developer has four things to settle: a ceiling on cost per task, a tolerance for lower quality, the timing metric to improve, and the requests to focus on (typical, slow or slowest). These four choices decide which faster setups are acceptable. They are the restriction questions of the `/claude-api latency-optimize` workflow, which poses up to four of them in a single multiple-choice prompt. A numeric target, or anything off limits, can be given in the free-text answer.